**How Ember AI shows its work**

Ember AI, the Claude-powered chat interface in Campfire's accounting platform, explains its logic and reasoning, shows its work, and provides source data. Anthropic's case study on Campfire, an accounting software provider for high-growth tech companies, describes this as "a critical requirement for accounting professionals." The interface handles natural language queries of financial data, audit support and flux analyses.